**`watchPaths` returned by a CwdChanged hook**

`watchPaths` is a JSON output field that a Claude Code `CwdChanged` hook can return after the working directory changes. It holds an array of absolute paths and sets which files the `FileChanged` event watches on disk. The array replaces the current dynamic watch list and is not added to it. Paths that come from your `matcher` configuration stay watched whatever the hook returns. An empty array clears the dynamic list, which is the typical choice on entering a new directory:

```json
{
  "watchPaths": []
}
```